**Q: I remember the titled single-select enum in SEP-1330's meta-schema requiring `oneOf`. Correct?**

The meta-schema requires `anyOf` there. In SEP-1330, the Model Context Protocol (MCP) proposal created on 2025-08-11, the meta-schema definition `TitledSingleSelectEnumSchema` (one choice from values with display names) requires `type`, fixed to `"string"`, and `anyOf`. Optional string `title` and `description` are allowed, and `additionalProperties` is `false`.

```json
{
  "type": "string",
  "anyOf": [
    { "const": "#FF0000", "title": "Red" },
    { "const": "#00FF00", "title": "Green" }
  ]
}
```

Your memory has a basis, because the same proposal's example of a titled single-select uses `oneOf` for its options, which differs from its meta-schema. Since SEP-1330 is only a historical record of the accepted design, settle the keyword by reading the current MCP specification.